A support team lead at an online furniture shop wants her agents to follow along with a customer's browser during a help session, but she does not want them to see what customers enter in certain sensitive fields. She asks a developer how to keep those values out of the agents' view.

The developer turns to the Zoom plugin, a partner-built Claude plugin for planning, building and debugging Zoom integrations, in Anthropic's knowledge-work-plugins GitHub repository. Its cobrowse-sdk skill includes a Privacy Masking example at `partner-built/zoom-plugin/skills/cobrowse-sdk/examples/privacy-masking.md`.

The example's instruction is to configure masking selectors, which specify the fields to be masked, for sensitive customer fields. Its stated purpose is that agents cannot view the protected values. The example itself contains no selector code and refers readers to two pages, "Features (official)" and "Get Started".